A contractor hand-edits the file describing his client's traffic mix, starts the load test, and it quits with exit code `1` without contacting the MCP server. One step reads:

```json
{ "method": "tools/call", "tool": "search", "argument": { "query": "mcp" } }
```

The MCP Inspector validates a `--load-scenario` file strictly. A step may contain `method`, its target (`tool`, `uri` or `prompt`), and the optional `args`, `meta`, `weight` and `name`. Any other key is an error, so the typo `"argument"` fails the run instead of silently sending no arguments. The corrected step is:

```json
{ "method": "tools/call", "tool": "search", "args": { "query": "mcp" } }
```

Every problem with a scenario file is reported the same way: the Inspector exits `1` with `load_scenario_invalid` before anything connects.